`skillCreationEnabled` controls whether users can create and upload their own skills in a third-party (3P) deployment of Claude Desktop. It was added in v1.25927.0 (2026-08-04) and defaults to on. Setting it to `false` has two effects: the creation and upload surfaces are hidden, and Claude's skill-creation tools are turned off. The Setup window lists it under workspace restrictions.